An operations engineer wants a continued reply to stop using a value he set on the call that was cut short. He assigns the zero value to that field in `thread.Params`, which already held zero, and the old value is sent anyway.

This is how resumes work on a message thread (beta) in the Anthropic Go SDK. With the `resumption-2026-10-08` beta and `Resumption` enabled, a resume reuses the params of the call that stopped. Each param must be replaced separately, in one of two ways: pass it to the call that resumes, or give it a different value in `thread.Params` or a tool runner's `Params`. Assigning the value they already hold does not replace it, even when that is the zero value. `option.WithHeader` does not replace it either. Most request fields, such as the model, must stay the same on a resume.